**We pay for Claude. Is that enough to push cost centers onto claude.ai projects from our ERP?**

*Finance keeps cost centers in an ERP system, and I'd like a nightly job to stamp them on our projects so spend reports line up. I assumed any paying customer could do this.*

Paying isn't the test. The feature you're describing is the Admin API for project tags, where a project tag is a label such as `cost_code` set to `CC-4410`. It's available only to Claude Enterprise organizations, and among those only to the eligible ones. If your organization is eligible, access is already there, with nothing to turn on. The API is in beta, so factor that into your planning. A Claude Console organization would break down cost by workspace with the Usage and Cost Analytics API instead.